**Q: I run hiring for a small team and heard Anthropic published something for planning interviews with Claude. What is it, and what does it do?**

That is the interview-prep skill, part of the human-resources plugin in Anthropic's GitHub repository anthropics/knowledge-work-plugins. The plugin's skills are domain knowledge that Claude uses automatically when relevant. This one creates structured interview plans with competency-based questions, meaning questions mapped to specific skills and behaviors, together with scorecards for rating the candidates. Its stated aim is "to evaluate candidates consistently and fairly." The human-resources plugin is primarily designed for Cowork, Anthropic's agentic desktop application, and it also works in Claude Code.